A developer of a role-playing game streams Claude's reasoning summary and dialogue to players, and each player reply continues the same conversation. To build the history, she glues the printed pieces together by hand and stops collecting a thinking block once its summary text seems finished.

That approach can lose part of the block. On the Claude API, a thinking block has a signature in addition to its summary, and in a stream the signature comes last. A display loop that handles only `thinking_delta` and `text_delta` events collects the words shown to players, and the signature is not among them.

To continue the conversation, she should build the final message with the SDK's helper so that the signature is kept. Her Python loop over `client.messages.stream`, using `thinking={"type": "adaptive", "display": "summarized"}`, can keep printing to the screen, while the message built by the helper goes into the history for the next turn.